Managed Agents, Claude Platform's agent product, accepts the `effort` setting in two places: on the agent's model object, or in the model override of a session. The setting controls how many tokens Claude spends responding. If neither place supplies a value, a default level takes effect. That default deserves attention, because for some models it is not the level the Messages API would use. The location differs between products too, since Messages API requests use `output_config.effort` instead.